The eFiling Rejection Diagnoser is an agent in the Claude Managed Agents fleet of ABC Legal, a U.S.-based legal document delivery company. It fires automatically when a court rejects a filing. The agent reads the job details, checks the court's rules and posts its diagnosis to Slack in about a minute. The same work used to consume hours of an employee's day.